To sort declined questions into buckets, the developer of a fitness-coaching app runs regular expressions over the sentence that the Claude API returns about each refusal. The matching is brittle, and a more suitable field sits right beside that sentence.

A refusal (`stop_reason: "refusal"`) comes with a `stop_details` object. Its `explanation` is meant for display, so the app can show it but shouldn't parse it. Its `category` is the field for program logic. The code has to accept category values that it doesn't recognize, which means a default branch instead of an exception, and it has to allow `null`.

For every other stop reason, `stop_details` itself is `null`, so the app should confirm the refusal before reading inside the object. Resumable Messages changes that: with it turned on, every response has `stop_details`, and the object's `type` repeats `stop_reason`.